**Q: `PostToolUse` hook on Bash sometimes gets no output in Claude Desktop Code sessions. Bug?**

It's a change from Claude Desktop v20.24353.0 (2027-01-05) for third-party (3P) deployments. If the user writes while a command is running, the hook can run before the command ends, and it then gets no output.

To prevent this, set `CLAUDE_CODE_DISABLE_BACKGROUND_TASKS` to `1` in Claude Code's managed settings. The cost is that commands and subagents stay in the foreground. If this would be your first managed setting, follow "Add a key to Claude Code managed settings" in the docs, because adding it can turn off other policies.